Developers who want annotations, privacy masking, a custom PIN system (Bring Your Own PIN, or BYOP) or session control in the Zoom Cobrowse SDK can find all four topics in one features reference, which describes the SDK's features as serving privacy, collaboration and customization. The file is `references/features-official.md` in the `cobrowse-sdk` skill. That skill belongs to the partner-built Zoom plugin, a Claude plugin for planning, building and debugging Zoom integrations, published in the anthropics/knowledge-work-plugins repository on GitHub.